**When the proxy operator needs to allow Claude Code's artifact host**

A proxy can decline to tunnel to a particular host. When the host it declines is `*.frame.claudeusercontent.com`, Claude can't read artifact content through that proxy in Claude Code, and the fix is a request to the person or team running the proxy to permit that host. You can recognize this case by its status code, 403, in the message `artifact content fetch failed (proxy refused the connection: HTTP 403)`. A 407 in the same position would point to missing credentials instead.